An apartment-building maintenance portal has Claude sort tenants' repair tickets in bulk. Its Ruby importer reads a reply out of every returned item without checking what kind of outcome it is, and it has no plan for the ones that failed or never completed.

A Message Batch entry in the Claude Ruby SDK has a `result` whose `type` names the outcome, and a `case` on that Symbol picks the right field:

```ruby
client.messages.batches.results_streaming(batch.id).each do |entry|
  result = entry.result
  case result.type
  when :succeeded
    puts "[#{entry.custom_id}] #{result.message.stop_reason}"
  when :errored
    puts "[#{entry.custom_id}] #{result.error.error.type}"
  else # :canceled or :expired
    puts "[#{entry.custom_id}] #{result.type}"
  end
end
```

The `:succeeded` branch reads `result.message` and checks `stop_reason`, because refused and cut-off replies land there as well. The `:errored` branch needs `error` twice in `result.error.error.type`. The `else` branch covers `:canceled` and `:expired`.